**When Claude Code returns an error result, can my code get the full result as an object, or only a message string? We use both Python and TypeScript.**

It depends on the language. The failure carries the message `Claude Code returned an error result: <the CLI's own error report>` in both Claude Agent SDKs, but the error type differs.

Python raises a `ResultError`, and its `data` attribute carries the full error result:

```python
try:
    ...  # code that uses the Agent SDK
except ResultError as e:
    print(e.data)
```

Versions of `claude-agent-sdk` before 0.2.140 raised a plain `Exception` here instead.

TypeScript rejects the message loop with a plain `Error` whose message has the same shape, so catch it around the loop and read the CLI's report after the colon.